Anthropic TypeScript SDK version 1.0.0, released on 2026-10-21, added support for a new API version, which carries the same date in its name: 2026-10-21. The release marked this support as a breaking change. Version 1.0.0 also extended the list spend limits operation in two ways: it added a `workspace_id` filter, and it added `usage_tier` as a scope type.